Auditing its fleet of desktop-driving agents, an events company lists the model behind each one: badge printing uses Claude Opus 4.5, seating charts use Claude Sonnet 4.5, and a vendor-portal helper uses Claude Opus 4.1. The lead developer needs to know which are at risk.

All three rely on earlier beta versions of the computer use tool, and their status on Anthropic-operated platforms differs. Claude Opus 4.5, listed for `computer_20251124`, is deprecated. Claude Sonnet 4.5 and Claude Opus 4.1, listed for `computer_20250124`, are retired, as are Claude Sonnet 4 and Claude Opus 4.

The Deprecation history on the Model deprecations page gives retirement dates and recommended replacements. Any agent that the company runs on a partner-operated platform needs a separate check, because those platforms set their own retirement schedules.